A 403 Forbidden response from a Compliance API session endpoint is the expected result when the call was authenticated with an Admin API key (`sk-ant-admin01-...`). That key type is refused by `/v1/compliance/apps/sessions/local` and `/v1/compliance/apps/sessions/remote` alike. The credential that works is a Compliance Access Key scoped to `read:compliance_user_data`. With it, a Claude Enterprise organization can read sessions and transcripts, and reading is all that either endpoint family offers.